**Q: pagesjaunes plugin for Claude: which tools does it expose?**

Three. The Claude marketplace listing for pagesjaunes, a plugin for finding local professionals in France, names these tools:

- `get_business_details_and_phone`
- `search_businesses`
- `search_businessesId_by_name`

Two of the names begin with `search_` and one begins with `get_`. Watch the spelling of the third when you refer to it: `search_businessesId_by_name` has a capital I in `Id`, attached directly to `businesses`, while the other two names are entirely lowercase with underscores between the words.